`.addBeta(...)` enables a beta feature when creating a beta Message Batch, a group of asynchronous Messages API requests, in the Claude Java SDK. The call belongs on the outer `BatchCreateParams` builder, which describes the whole batch. It does not go on the `Request.Params` builder, which holds one request's model, token limit and messages. The batch is then sent through `client.beta().messages().batches()`.

```java
import com.anthropic.models.beta.messages.batches.BatchCreateParams;

// request is a BatchCreateParams.Request built earlier
BatchCreateParams params = BatchCreateParams.builder()
    .addBeta("output-300k-2026-03-24") // not Claude Opus 5.6 or Claude Sonnet 5.6
    .addRequest(request)
    .build();
```